**Q: We run Claude Haiku 5.5 on Microsoft Foundry and Claude Opus 5.6 on Bedrock. Are classifier refusals only a concern for the biggest models on Anthropic's own API?**

No, both of your setups are covered. Refusals (requests declined by safety classifiers) and fallback (retrying on another model) apply to these models:

- `claude-fable-5-2`, `claude-fable-5-1`, `claude-fable-5`
- `claude-mythos-5-2`, `claude-mythos-5-1`, `claude-mythos-5`
- `claude-opus-5-6`, `claude-opus-5-5`, `claude-opus-5`
- `claude-sonnet-5-6`, `claude-sonnet-5-5`
- `claude-haiku-5-5`

Support is stable on the Claude API, Amazon Bedrock, Amazon Bedrock (bedrock-runtime), Claude Platform on AWS, Claude Models on Google Cloud (both Anthropic managed and Google managed) and Microsoft Foundry. Two of the retry approaches, server-side fallback and client-side fallback, are themselves still in beta.